**My understanding is that once a cloud account is linked to Anthropic, every program we're approved for works on every Claude platform in it. Correct?**

Not quite. Linked cloud accounts, which prove that you administer an AWS account, Google Cloud project, or Azure subscription, can cover five platforms: Amazon Bedrock, Claude Platform on AWS, Claude Models on Google Cloud (Anthropic managed), Claude Models on Google Cloud (Google managed), and Claude in Microsoft Foundry.

Coverage and program availability are separate things. A link can't make an Anthropic program work on a platform that doesn't offer it. For the Cyber Verification Program, the Claude Help Center lists the platforms that offer it. That program also has access levels that you turn on for each linked AWS account or Google Cloud project after approval.